**Q: Swapped `claude-sonnet-5` for `claude-sonnet-5-5`, left effort alone, and the amount of thinking changed. Bug?**

It's expected. Effort, the `output_config.effort` value in the Messages API, controls how much work Claude puts into a response, including how much it thinks. Claude Sonnet 5.5 calibrates its levels differently from Claude Sonnet 5, so a level with the same name doesn't produce the same amount of thinking on both. Both models default to `high` on the Claude API, but the matching name doesn't mean matching thinking. Instead of carrying the Sonnet 5 value over, run a fresh effort sweep: test your evals on Sonnet 5.5 at several of its five levels (`low`, `medium`, `high`, `xhigh`, `max`) and choose from the results.